**One local folder for inputs and outputs of a Claude Cowork law firm review**

Reviewing an outside law firm in Claude Cowork uses a single folder on the user's machine in both directions: Claude reads from it, then writes the variance table and talking points into it. A folder such as `Legal-Ops / OC-Review-Q2` might hold `outside-counsel-billing-guidelines.pdf` and `matter-budgets-FY26.xlsx`, the billing guidelines and the matter budget tracker. After gathering those together, the user opens the Claude desktop app and picks the folder with Add folder.